Nadia pastes a Vimeo address onto a slide and gets only a link, with no player. Her support desk confirms that she runs Claude Desktop on third-party (3P) 20.3155.0 or later, where decks can play videos, and that nobody set `artifactsEmbeddedVideosEnabled`, the key that turns videos off, to `false`. Three other cases also make a slide link to a video instead of playing it:

- `disableNonessentialServices`, the setting that turns off non-essential services, is `true`. Design and Slides keep working with it on, without videos.
- The organization is HIPAA-ready, which applies to organizations on the Enterprise Admin Console.
- The organization uses Claude for Government, where videos are off by default.

The desk finds `disableNonessentialServices` set to `true`, which explains the link on Nadia's slide.